# Troubleshooting: a compliance activity doesn't show the before and after

These entries concern records returned by the Claude API's compliance activities feed, `GET /v1/compliance/activities`. Activity types differ in how much of a change they describe.

**A Claude Code profile update contains no settings.** This is expected. `org_claude_code_managed_settings_profile_updated` says that a managed-settings profile was renamed or had its settings document replaced, but the document is left out of the record. Contents are referenced by identifier and version only.

**`updated_fields` lists `"settings"`, yet the settings look the same as before.** On that same activity, the optional `updated_fields` array names the fields that the update request carried: `"name"`, `"settings"`, or both. It is not a value diff. A field written with the value it already had is listed anyway, so an entry shows that the field was written and does not prove that it changed.

**A compliance API settings record shows one state only.** `org_compliance_api_settings_updated` (`OrgComplianceAPISettingsUpdated`) reports the state after the change. `compliance_api_enabled` says whether the compliance API is enabled for the organization, and `compliance_api_logging_enabled` says whether compliance activity logging is. Each is optional and may be a boolean or null, so code should not read an absent value as `false`.

**A Cowork mode or browser activity has no `previous_value` or `current_value`.** The `_enabled` and `_disabled` types of `org_cowork_act_without_asking_mode`, `org_cowork_auto_mode` and `org_cowork_browser_pane` hold just `type`, `actor`, `id`, `created_at`, `organization_id` and `organization_uuid`. The Cowork Agent activities do define those two value fields, but these six types do not. The suffix of `type` gives the direction of the change.